To switch a single control on or off for a Google Cloud project, or to point one region at a different key or bucket, an organization using the Claude API only needs to send the parts it wants changed. Omitted controls and omitted regions stay as they are. The beta Organization endpoint that does this is Update Google-Managed Project Data Controls:

```
POST /v1/organizations/providers/google/projects/{project_number}/data_controls
```